**Q: My conversation on Claude's beta Messages API was huge, but the `compaction` entry at the end of `usage.iterations` shows just a few thousand tokens. Doesn't that entry report how much context got compacted away?**

It doesn't. A `compaction` entry reports the token usage of the compaction operation itself, which is the server-side request that summarizes the context being closed. The size of the context that was compacted away is a different quantity, and the entry's counts can be much smaller than it. For example, a compaction that closes a ~200k-token context can report only a few thousand tokens. Do not derive the context window size from a `compaction` entry, even when it is the last entry in the array. Use the last `message` entry for that calculation.